**Q: Our load balancer already sends `X-Forwarded-*` headers. Can't Claude apps gateway work out its own external address from those, so I can skip `public_url`?**

No. Claude apps gateway builds two things only from `listen.public_url`: the `redirect_uri` it uses with your identity provider, and its discovery document. It never derives them from `X-Forwarded-*` headers, whatever your front end sends.

The value is the gateway's external `https://` origin, and it is required for any non-loopback bind. A gateway listening on `0.0.0.0` behind a load balancer, as in the Google Cloud example, therefore has to set it in `gateway.yaml`:

```yaml
listen:
  host: 0.0.0.0
  port: 8080
  public_url: https://claude-gateway.internal.example.com
```